# Worked example: a control band on CI test failure rate

Anthropic's AI-native SDLC playbook (Louis Claxton, August 21, 2026) illustrates its Stage 6 "closing the loop" play with a version-controlled file, `bands.yaml`. A deterministic script compares a metric with its rolling baseline, and a control band is a threshold set in standard deviations (σ).

```yaml
metric: ci_test_failure_rate
baseline: rolling_30d
rules: western_electric
tiers:
  1sigma: { action: log }
  2sigma: { action: diagnose,
            tools: "Read,Grep,Bash(gh run view *)" }
  3sigma: { action: propose,
            routes: [pull_request, runbook:rollback-deploy] }
```

At 1σ the script only logs. At 2σ Claude is invoked read-only to diagnose with the listed tools. At 3σ it may act through a pull request or the `rollback-deploy` runbook.

Suppose the failure rate crosses 3σ. The agent quarantines the flaky test or opens a revert PR, and the review gate decides. The playbook describes two other cases. A 3σ breach of post-deploy 5xx rate, with a deployment in the window, leads the agent to trigger the existing rollback pipeline. A drift rule tripped by PR cycle time leads to a report for engineering leadership, which shows that the harness handles process metrics too.

Claude is called only after a breach, and the tier limits its actions. Permissions and managed settings deny production access, and runbooks are approved beforehand. A service owner triages and approves findings, changes pass normal PR review, and invocations, findings and triage decisions are logged with timestamps.

The agent writes its diagnosis as `intent.md`, the Stage 1: Plan document. The leading indicator is the time from breach to that file reaching the triage queue, compared with the old time from incident to post-mortem action. The lagging indicators are the share of findings that become merged fixes and repeat incidents of the same class, which should fall as fixes add eval cases.